**Q: How long does the Anthropic Python client wait before giving up on a request? Can I shorten it?**

Ten minutes is the default request timeout in the Anthropic Python SDK for the Claude API. To change it, pass `timeout` as a float when creating the client. The unit is seconds:

```python
import anthropic

client = anthropic.Anthropic(timeout=20.0)
```

That client uses a 20-second timeout. When a request exceeds its timeout, the SDK raises `anthropic.APITimeoutError`, and it retries according to the `max_retries` setting. If only one call needs a different limit, `client.with_options(timeout=5.0)` overrides the timeout for that call without changing the client.